**An `agent.custom_tool_use` handler in Python**

`agent.custom_tool_use` events in Claude Managed Agents (beta) are handled by permission: run on `"allow"`, confirm first on `"ask"`, and do nothing on deny, since the server answers that call. `call_tool` and `approved_by_user` are your functions.

```python
with client.beta.sessions.events.stream(session.id) as stream:
    for event in stream:
        match event.type:
            case "agent.custom_tool_use":
                match event.evaluated_permission:
                    case "allow":
                        client.beta.sessions.events.send(session.id, events=[{
                            "type": "user.custom_tool_result",
                            "custom_tool_use_id": event.id,
                            "content": [{"type": "text", "text": call_tool(event.name, event.input)}],
                        }])
                    case "ask":
                        approved = approved_by_user(event.name, event.input)
                        client.beta.sessions.events.send(session.id, events=[{
                            "type": "user.tool_confirmation",
                            "tool_use_id": event.id,
                            "result": "allow" if approved else "deny",
                        }])
                        if approved:
                            client.beta.sessions.events.send(session.id, events=[{
                                "type": "user.custom_tool_result",
                                "custom_tool_use_id": event.id,
                                "content": [{"type": "text", "text": call_tool(event.name, event.input)}],
                            }])
            case "session.status_idle" if event.stop_reason.type != "requires_action":
                break
```

Dropped streams and restarts aren't handled, nor are confirmations for built-in or MCP tools. If a call closes mid-approval, after an interrupt or another client's denial for instance, the tool still runs.